Warehouse supervisors wanted a "wrap up this shift so far" button in their inventory agent. The developer copied the agent's normal request, which already carries settings for automatically trimming history, and added the summarize option on top. That combination is not allowed.

The button relies on on-demand compaction, in beta on the Messages API with the `compact-2026-09-04` header. The trimming settings live in `context_management`, the field used by threshold compaction and context editing. One request cannot contain both `compaction` and `context_management`, so the button's request must drop `context_management` and add only:

```json
{
  "compaction": {"type": "summarize"}
}
```

It keeps the conversation's system prompt and tools. The SDK tool runner omits the context management field when it builds a compaction request, though it cannot compact while that field holds a compaction edit.